Coinversa Pulse is a plugin listed in the Claude marketplace. It supplies live trading data from Hyperliquid for crypto, stocks, gold and oil. Its listing says users can see what the best traders and whales are doing on Bitcoin, ETH, the S&P 500 and more. The plugin offers market data and analytics only, and the listing states that it is not investment advice.